# Design note: storing join request and library activities

This note describes a storage layout for part of the Compliance API feed, `GET /v1/compliance/activities`: requests to join an organization, and member submissions of skills or plugins to the organization library.

## One base table

Each row holds the `actor` and the optional `type`, `id`, `created_at`, `organization_id` and `organization_uuid`. That is the whole payload for four join request types, which therefore need no detail table: `org_join_request_created` (a user asked to join), `org_join_request_dismissed` (an admin dismissed a request), `org_join_requests_bulk_dismissed` (an admin dismissed requests in bulk) and `org_join_request_instant_approved` (a request was approved instantly).

## A detail table for library activities

Library activities have their own fields, which drive three choices.

**The policy column accepts four values.** On `org_library_submission_created`, `publish_policy` captures the organization's Publishing setting at the time of submission: "review" for Requires review or "open" for Open. The enum also contains "off" and "unspecified", so a constraint limited to two values is too narrow.

**Withdrawal is its own end state.** A pending submission that is withdrawn before any reviewer decides produces `org_library_submission_withdrawn`. We store its `library_submission_id`, `source_plugin_id`, `source_kind` ("plugin", "skill" or "unspecified") and `reason` ("requester", "source_removed" or "unspecified"), and we close the submission without counting it as a denial.

**The hash is not a key.** On `org_library_submission_resolved`, `content_hash` is a hex SHA-256 digest of the submitted version's archive in the form in which it was submitted; the content itself is never included. Only records with `publish_completed` true have it set, and it may be empty there too. The column must allow empty values.